**Q: Shouldn't trimming the prompt, warming the cache and using message threads always help latency on the Claude API?**

They help only when the workload has the right shape. The Claude Cookbook's latency optimization guide (November 2, 2026) ruled out all three of these input-token levers for its example agent. Sending fewer input tokens was out because most of the prompt was the policy manual that the tasks needed. Cache pre-warming was out because the prompt was too short for it to matter. Message threads, which avoid resending the conversation, save a little on each call, and the agent's tasks took too few calls for that saving to add up. Prompt caching was the input-side lever the guide kept. Check your own prompt length and calls per task before adopting the others.